**Which SDK calls does an async Managed Agents tool client need?**

A Python client that answers tool calls in a Claude Managed Agents session has four jobs: post answers, watch new events, replay past events and check whether the session has ended. The reference loop for custom tools (Python 3.11+, `anthropic` 2.19.0+) covers them with the beta calls below, all made on a `sessions` object taken from an `AsyncAnthropic` client configured with `max_retries=10`.

```python
sessions = AsyncAnthropic(max_retries=10).beta.sessions

await sessions.events.send(session.id, events=[event])       # post
async with await sessions.events.stream(session.id) as stream:  # watch
    status = (await sessions.retrieve(session.id)).status    # check
    async for event in sessions.events.list(session.id):     # replay
        ...
```